`client.beta.sessions.events.send(session.id, { events: [...] })` is the TypeScript method that carries client events into a Claude Managed Agents (beta) session. Both `user.message` and `user.tool_confirmation` go through it. Events in the other direction, from the agent or about session status, are read from `client.beta.sessions.events.stream(session.id)`. Open that stream before sending the message, because it delivers only events that occur after it opens.

```typescript
const stream = await client.beta.sessions.events.stream(session.id);
await client.beta.sessions.events.send(session.id, {
  events: [{ type: "user.message", content: [{ type: "text", text: "Review the auth module" }] }],
});
```